**The Use this choice for future requests checkbox**

**Use this choice for future requests** is a checkbox on the Claude Tag prompt that asks to use personal connectors, the tools on a user's claude.ai account. Selecting it before choosing **Allow** or **Allow with review** saves that answer for future tasks in every Slack channel. With a choice saved, Claude starts a task the user @-mentions it for without showing the prompt.